**How much to include when replying to a run's tool call**

A reply to a tool call needs only one identifier, even when the call came from one of many threads in a dynamic workflow run. In Claude Managed Agents (beta), the call's own ID is sufficient: send `tool_use_id` or `custom_tool_use_id` and no thread identifier. If your code wants to know where the call originated, the tool-use event supplies that in `session_thread_id`.